**Getting the answers out of a finished job**

Thousands of alt-text captions for a stock illustration library are ready, according to the job's status. The developer holds a `MessageBatch` object in Java and can't find the captions anywhere on it.

Results from Claude's Message Batches API, the asynchronous route for Messages API requests, are read through a separate call: `client.messages().batches().resultsStreaming(batch.id())`. It returns a `StreamResponse<MessageBatchIndividualResponse>`, where each item is the outcome of one request. Open it in a try-with-resources block and iterate with `results.stream().forEach(...)`.

```java
import com.anthropic.core.http.StreamResponse;
import com.anthropic.models.messages.batches.MessageBatchIndividualResponse;

try (StreamResponse<MessageBatchIndividualResponse> results =
        client.messages().batches().resultsStreaming(batch.id())) {
    results.stream().forEach(response ->
        System.out.println(response.customId()));
}
```

Items arrive in any order, so each caption is matched to its illustration by `customId()`, never by position. Results remain available for 29 days after the batch's creation.